**Omitting `prefix_mismatch_behavior`: what you take on**

`prefix_mismatch_behavior`, under `thinking.block_binding` and enabled by the Claude API beta header `thinking-binding-controls-2026-08-01`, decides how a thinking block that fails the prefix check is treated. The prefix check fails when content before the block has changed. Production code on models with preserved thinking, such as `claude-sonnet-5-5`, can log and handle the "bound to a different conversation" 400 error so the conversation continues. If requests leave the setting unset instead, failing thinking can reach Claude, and you should watch production traffic for it.